# Glossary of structural keywords in Claude structured outputs

Structured outputs on the Claude API accept standard JSON Schema with limitations. Each entry gives a keyword's status. Some rules and limits differ on Claude 5.5 and earlier models.

**`additionalProperties`**: Controls keys that an object does not list. It must be `false` on objects, and other values return a 400 error.

**`allOf`**: Combines schemas. It is supported with two exceptions, both 400 errors. One is conflicting schemas, for instance with different `type` values. The other is a list of two or more schemas in which one directly contains `$ref`, `anyOf` or `allOf`.

**`anyOf`**: Lists alternatives. It is supported, provided its schema object holds no keywords such as `type` or `properties`. Annotations like `title` and `description` may accompany it.

**`const` and `enum`**: Fix a value or a set of values, which the output matches exactly. Strings, numbers, booleans and nulls are allowed. Complex types within an enum return a 400 error.

**`default`**: Supported for every supported type.

**`not`**: Unsupported, with a 400 error.

**`oneOf`**: Unsupported, with a 400 error. Write `anyOf` in its place.

**`required`**: Names the mandatory properties and is supported.

**`"$ref": "#"`**: Points at the root schema. The API accepts it outside `$defs` and `definitions`, yet recursive schemas remain unsupported. Recursion built with `$defs` or `definitions` fails with a 400 error. For tree data such as an org chart, return a flat array whose items each name their parent.

**`type`**: May be object, array, string, integer, number, boolean or null.